**Q: Anthropic.Mcp 1.0.0, C#. What broke?**

Two changes were marked as breaking in the 1.0.0 release of Anthropic.Mcp, the package in the Anthropic C# SDK (repository anthropics/anthropic-sdk-csharp), which came out on 2026-10-21:

1. It added support for the new API version 2026-10-21. This item was also listed as a feature of the release.
2. It set a new minimum dependency: the package began to require `Anthropic` 13.0.0 or later.

Those two items were the full list of breaking changes for that version. The second one can be checked directly in your project: look at which version of the `Anthropic` package you reference, and move it to 13.0.0 or later if it is lower.